**Switching namespaces with the Endor Labs Agent Kit**

The Endor Labs Agent Kit plugin for Claude Code lets a user change the active Endor Labs namespace with a prompt. After the plugin is installed, the prompt takes this form:

```
switch to namespace my-company.my-project
```

Here `my-company.my-project` is only an example namespace, and the user replaces it with the namespace that should become active.